**Which user message ends the turn for thinking blocks**

During a tool loop, Claude's reasoning survives from one request to the next even on models that discard older thinking by default, such as Claude Haiku 4.5 or, where still served, Claude Sonnet 4.5, Claude Opus 4.1, Claude Opus 4 and Claude Sonnet 4. The thinking blocks go away only when the user sends something else, for example a text follow-up. What decides the outcome in the Claude API is the content of the user message: one that returns tool output in a `tool_result` continues the current turn and strips none of that turn's thinking.